Richard Socher and Bryan McCann are the two AI researchers whose vision gave rise to You.com, the productivity platform that uses Claude. Anthropic's customer story on You.com describes Socher as the fourth most-cited researcher in Natural Language Processing (NLP) and a former Chief Scientist at Salesforce. McCann previously led AI research at Salesforce, and he was You.com's CTO at the time of the story.